**`/product-legal:matter-workspace list`**

`list` is a subcommand of the matter-workspace skill in the product-legal plugin of Anthropic's claude-for-legal repository. A matter is one client engagement with its own folder, named by a slug. The skill tells Claude to enumerate `matters/*/matter.md`, take each matter's status from the file's front-matter or first few lines, and print a table with this header:

```
| Slug | Client | Matter type | Status | Opened | Active |
|---|---|---|---|---|---|
```

An asterisk (`*`) marks the currently active matter. If any `_archived/*` matters exist, they go under a separate "Archived" heading.